Jonas added a logging wrapper around all calls in his lead-research agent's browser driver. Right afterward, the model was offered zooming and drag actions that his backend never implemented.

Normally, the browser toolset (`browser_toolset_20260801`), a beta helper in the Anthropic TypeScript SDK, sends any member a driver doesn't override as `enabled: false`. His wrapper overrides `execute(ctx, name, input)`, the hook that runs code around every call, and overriding `execute` marks every member as served. The model is then offered every member that is on by default.

He turns off the ones he doesn't serve in the `configs` option:

```ts
const browser = new MyBrowser(backend, {
  configs: {
    zoom: { enabled: false },
    left_click_drag: { enabled: false },
    hold_key: { enabled: false },
  },
});
```

`file_upload`, `read_console`, `read_network` and `javascript_exec` are off by default, so they need no entry.